A support lead at a furniture retailer finds that the agent handling refund requests has stopped working. Its page shows it as paused, and she can't start it again. The company runs a self-hosted Managed Agents server with risk detection, the feature that reviews agent sessions, flags risky ones and can pause agents automatically.

On a self-hosted Managed Agents server, an agent paused by risk detection or by an administrator can be resumed only by an administrator, so she needs to ask one. If the agent's page has no **Resume**, risk detection might be off on the server. Possible causes include using your own authorization service, a server set up for several tenants, or `risk_detection.serve` set to `false`. After a resume, the next check can pause the agent again if it still meets the automatic pause rule.